The courier-dispatch assistant at a delivery firm resends a request whenever its prompt-comparison field comes back without an answer, because the developer took an empty answer for a failed call.

Those retries are unnecessary. Cache diagnostics, which compares a Messages API request with the previous one to explain prompt cache misses, is best-effort: it never blocks a request and never makes it fail. A missing answer takes one of two forms. A `cache_miss_reason` of type `unavailable` means diagnostic information was not available, although the request was processed normally. `cache_miss_reason: null` means the comparison was still running, so the next turn is the place to look. With the Python SDK, log the state and deliver the reply in `response`, the result of `client.beta.messages.create`:

```python
if response.diagnostics is not None:
    reason = response.diagnostics.cache_miss_reason
    print("pending" if reason is None else reason.type)
```